**Which setup answers are shared across the claude-for-legal plugins, and which does each plugin keep to itself?**

According to the `cold-start-interview` skill of the `regulatory-legal` plugin in anthropics/claude-for-legal, company-level answers belong in one shared company profile, `~/.claude/plugins/config/claude-for-legal/company-profile.md`. It holds your practice setting, company name, industry, what the company sells, size, jurisdictions, regulators, risk appetite and escalation names. If the profile exists, the skill says those questions should not be asked again.

Questions particular to a plugin stay with that plugin. The skill's examples are playbook positions, review framework, house style and supervision model.